**Today our MDM profile installs a couple of plugins and MCP servers for everyone who uses Claude Code. Will the Enterprise Admin Console push those out once we switch?**

It won't. The Enterprise Admin Console can't install plugins or MCP servers for developers in Claude Code in the terminal. Installing them needs managed settings on the computer, meaning a `managed-settings.json` file, an MDM profile, or a registry policy. If your organization can't do without those installs, keep managed settings beside the console on those computers instead of removing them. Review what your current profile installs before the removal step, so that you make this choice ahead of time.